**Worked example: opening the RTMS signaling socket for a Video SDK session**

Suppose Zoom has announced an RTMS media stream for a Video SDK session. Its webhook payload names the session with `session_id` ("SessionABC...") and has no `meeting_uuid`; it also supplies `rtms_stream_id`, `server_urls` and `signature`. A meeting or webinar payload would use `meeting_uuid`, and webinars do not switch to `webinar_uuid`. The Zoom plugin for Claude handles all of these cases with one piece of code:

```javascript
const signalingWs = new WebSocket(payload.server_urls);

const idValue = payload.meeting_uuid || payload.session_id;

signalingWs.on('open', () => {
  const signature = generateSignature(
    CLIENT_ID,
    idValue,
    payload.rtms_stream_id,
    CLIENT_SECRET
  );

  signalingWs.send(JSON.stringify({
    msg_type: 1,                    // Handshake request
    protocol_version: 1,
    meeting_uuid: idValue,
    rtms_stream_id: payload.rtms_stream_id,
    signature: signature,
    media_type: 9                   // Audio(1) + Transcript(8)
  }));
});
```

The first line opens the signaling WebSocket at the address from `server_urls`. Because this session has no `meeting_uuid`, `idValue` falls back to the `session_id`.

When the socket opens, `generateSignature` builds the handshake signature from four inputs: the client ID, the meeting UUID or session ID, the `rtms_stream_id` and the client secret.

The handshake is then sent with `msg_type: 1` and `protocol_version: 1`. Its ID field is still called `meeting_uuid`, so for Video SDK it carries the session ID. The value `media_type: 9` is the sum of audio (1) and transcript (8), and it requests both.